**Q: Do I generate the identifier for a new agent myself in Claude Managed Agents, the way I would pick a primary key?**

No, the API supplies it. When you create an agent in Claude Managed Agents (beta, header `managed-agents-2026-04-01`), the response echoes your configuration and adds an `id`, a `type`, a `version` and timestamps. An excerpt:

```json
{
  "id": "agent_01HqR2k7vXbZ9mNpL3wYcT8f",
  "type": "agent",
  "version": 1,
  "created_at": "2026-04-03T18:24:10.412Z",
  "updated_at": "2026-04-03T18:24:10.412Z"
}
```

The `id` is what you reference each time you start a session with that agent. A new agent has `version` 1, and the number increments each time an update changes the agent. Some agent-setup behavior is different on Amazon Bedrock.